The HR business partner at a small design studio has two people out on leave and no HR software that tracks time away. She wants the employment-legal plugin in Anthropic's claude-for-legal repository to keep track of them anyway.

It can, through a local file. During cold-start setup Claude asks whether the company has an HRIS, the HR system that tracks employee leave, and whether legal can read it. That answer feeds /leave-tracker and /log-leave. With HRIS access, the tracker pulls leaves automatically. Without it, the tracker runs off a local register file that the user updates manually. For the studio, the step is to add each leave that is currently open with this command:

```
/employment-legal:log-leave
```

Where an HRIS was named, the setup instead offers to run the leave tracker right away to see whether anything is open.